A finance operations lead builds adoption dashboards that count sessions and tool calls. Prompt and reply text adds nothing to her charts, so she has been stripping it out with a script.

Cowork's OpenTelemetry monitoring (Team and Enterprise plans) can send metadata only. Three steps work together:

1. Save an empty **Content capture** selection in **Organization settings > Data and privacy**, if the organization's settings show those checkboxes. Not every organization has them yet.
2. Deploy the `otlpContentCapture` key with the value `[]` to each device, using a device management tool.
3. Keep each device on Claude Desktop 1.26832.0 or later, which follows both settings.

Versions before 1.15962.0 ignore both settings and can send content. Chats and sessions that already started can carry content for longer, so some text may still arrive after the change.